Thirty turns into a session, the developer of a city-council meeting summarizer worries that the cache markers added along the way are piling up toward a cap.

On message threads, a Claude API beta (header `message-threads-2026-08-12`) that stores the conversation server-side, a request with `thread` may hold at most 4 `cache_control` breakpoints. Those on earlier stored messages are not counted, so they don't accumulate. Three things are counted: the top-level `cache_control` as one, the breakpoints in the current request's messages, and the breakpoints that the create request put on `system` and `tools`, which count again on each continue request even though those fields aren't resent.

With one breakpoint on `system`, one on `tools` and the top-level field, a continue request has room for one more. A fifth returns a 400 error with the code `thread_unsupported_request`.